The Claude Managed Agents vault presents every MCP credential as `Authorization: Bearer <token>`, according to the README of the Sentry triage quickstart. That holds for both credential types, `mcp_oauth` and `static_bearer`, and neither has a field for a different scheme. The README lists this as a known limitation and says the same gap applies to any MCP server that uses a non-`Bearer` scheme for pre-issued tokens.